**Is the Slop Test in Anthropic's small-business plugin only a list of banned words?**

No, it also covers the shape of a message. The Slop Test, part of the plugin's outreach-composer skill, names five structural tells of machine-written email. The first is three neat parallel bullets, since real people write one thing or a messy list. The second is a sentence that restates the one before it, because generated copy pads and business owners do not. Third is paragraphs all of the same length, whereas real writing is "lumpy." Fourth is em dashes everywhere, as owners use commas and periods. The fifth is a closing that summarizes what was just said, which the file calls filler by definition in a 90-word email.